After a merger, one insurance quoting platform has a C# half and a Java half, and both send Claude requests. An architect searches the Java code for the word "middleware" and the C# code for "interceptor", hoping to copy a logging step from one side to the other.

The Anthropic SDK's hook for running code around each request goes by both names, middleware and interceptor, and each language spells it its own way.

In the C# SDK, register several at client creation with `Handlers = [first, second]`. Each forwards the request by calling `next(request, cancellationToken)`.

In the Java SDK, chain the registrations: `.addInterceptor(first).addInterceptor(second)`. Each forwards the request by calling `nextClient.execute(request, requestOptions)`.

The forwarding call has the same role in both. Code ahead of it runs as the request goes out, code after it runs as the response comes back, and its response or a replacement is returned.